**Is the Bedrock client for Claude imported from the same place in Python and TypeScript? And is the method for generating text different on Bedrock?**

The imports differ. Python uses `from anthropic import AnthropicBedrock`, while TypeScript uses `import AnthropicBedrock from "@anthropic-ai/bedrock-sdk"`. Set the AWS region for the request with `aws_region` or `awsRegion`. Both languages generate text through `client.messages.create`, given a model, `max_tokens` and `messages`:

```python
from anthropic import AnthropicBedrock

client = AnthropicBedrock(aws_region="us-west-2")
message = client.messages.create(
    model="global.anthropic.claude-opus-4-6-v1",
    max_tokens=256,
    messages=[{"role": "user", "content": "Hello, world"}],
)
print(message.content)
```

That ID calls Claude Opus 4.6. Models numbered 4.6 or lower don't support the latest SDK's default API version, `2026-10-21`, on Amazon Bedrock and can return a 400 error. For them, install `"anthropic[bedrock]<2"` with pip or `@anthropic-ai/bedrock-sdk@0` with npm.